**How do I tell whether my Claude offering's output is "open-ended" or "limited"?**

Look at what your own customers (end customers) can get back. Output is open-ended if they can get Claude to produce almost anything, such as code, essays, or a video of any scene. Output is limited if they get only what your product allows, such as listings from your catalog or answers about their own bookings.

This is one of two questions that classify an offering as promptable or non-promptable. The other asks whether end customers can instruct Claude in their own words. An offering with limited output is non-promptable even when people type freely, as in a shopping assistant that returns only your listings. The limit counts only if your product enforces it.